**Required frontmatter fields in a Claude Code subagent file**

`name` and `description` are the only required fields in a Claude Code subagent file's frontmatter. The `name` is the subagent's unique identifier, and the `description` tells Claude when to delegate to it. Other fields, such as `tools` and `model`, are optional. This frontmatter is therefore complete:

```markdown
---
name: code-reviewer
description: Reviews code for quality and best practices
---
```